**No reply after returning tool output**

A client returns a tool's output to a Claude Managed Agents (beta) session, gets no error, and then sees no response from the agent. If the session is at its budget, this is the intended behavior: the output has been stored, but a session at its spend cap issues no further model requests. Change or remove the budget to let it continue. Results sent this way, as `user.tool_result` or `user.custom_tool_result`, are called settle events because they close out work already in progress.